A self-hosted environment in Claude Managed Agents, where tool execution such as `bash` and file operations happens in the developer's own infrastructure, does not limit `web_search` or `web_fetch`. The same is true of `unrestricted` networking. Unless the job needs the web, both tools should be turned off. The setting is `enabled: false`, placed on each tool's `configs` entry in the agent toolset.